**Q: What precautions does /alts-brief take before showing a fund's IRR? I've been burned by strange return numbers in meetings.**

The `/alts-brief` skill in Anthropic's Claude for Financial Advisors plugin sets several checks on IRR (internal rate of return) and related figures. Returns are treated as inception-to-date, so Claude is told not to compute a per-quarter IRR from period figures. Before display, Claude checks whether the IRR arrives as a decimal fraction. An implausibly large result is flagged as reflecting an early or unusual cost basis, rather than presented as a return the advisor can explain. The skill also requires the brief to say whether figures are net or gross, and it prohibits mixing the two within one comparison.